`google/auth` in PHP and `googleauth` in Ruby get installed next to the Anthropic SDK for Claude Models on Google Cloud (Google managed). Rust takes another route: it enables the `vertex` feature on the `anthropic` crate and adds `tokio` with the `macros` and `rt-multi-thread` features.

```bash
# PHP
composer require anthropic-ai/sdk google/auth
# Ruby
bundle add anthropic
bundle add googleauth
# Rust
cargo add anthropic --features vertex
cargo add tokio --features macros,rt-multi-thread
```